**If our organization-wide controls work well, does that cut down the SOX testing we have to do?**

It may. The audit-support skill in Anthropic's finance plugin says effective entity-level controls may reduce the extent of testing needed for process-level controls. Entity-level controls are broad controls affecting multiple processes, with examples including the risk assessment process, internal audit and management's monitoring of control effectiveness. Two limits apply. The skill says "may," so a reduction is possible and not guaranteed, and it depends on the entity-level controls being effective. The reduction also concerns how much testing is done, since the skill separately holds that entity-level controls typically cannot replace process-level controls. Testing workpapers should be reviewed by qualified financial professionals.